When cost was a constraint for the phone line, the Claude Cookbook's November 2, 2026 latency eval found a setting that began responding just as fast as Opus 5.5 at low effort with fast mode (0.65 seconds to the first token at the 90th percentile) for roughly a quarter of the price. Callers would wait longer for the complete reply, since the 90th-percentile time to the last token rose by 5.1 seconds, and accuracy was 95.9% on the synthetic workload. That cheaper setting was Sonnet 5.5 at medium effort with bigger pages of results.